An IT operations team runs a ticket-triage agent on its own server with self-hosted Claude Managed Agents, and the server sends its model calls to a Microsoft Foundry resource. The company has legacy zero data retention (Legacy ZDR) on one of its Azure subscriptions. The engineer maintaining the agent isn't sure whether requests coming from an agent server count, or whether only direct application calls do.

They count, under one condition. If Legacy ZDR is enabled for the subscription that holds the Foundry resource, it covers the server's model calls in the same way as other calls to Claude through Foundry.

The thing to verify is which Azure subscription contains the Foundry resource that the server calls. Legacy ZDR on a different subscription doesn't carry over. The Anthropic account team or the Microsoft seller can answer questions about that subscription's retention settings.